**Failed attempts to access Claude project documents**

A failed attempt to access a document in a Claude project leaves a record in the Claude Compliance API activity feed (`GET /v1/compliance/activities`). The targeted project is identified in `claude_project_id`. The document may not be identified: if the request lacked a well-formed document identifier, the optional `claude_project_document_id` field is left out. These failures are logged with the type `claude_project_document_access_failed`.